**Sandbox creation starts the 30-day clock**

Sandbox creation is the event that fixes how long Claude Managed Agents (beta) preserves sandbox state. The window runs for 30 days from that moment, and activity in the session does not extend it. When the window closes, the sandbox's files, installed tools, and other state become unrecoverable, and resuming the session gives the agent a fresh sandbox. If your workflow relies on something in the sandbox, instruct the agent to write the important artifacts to outputs while the window is still open.